An admin at a stationery wholesaler's catalog-writing tool receives an email from Anthropic about a failed cloud bucket and suspects a misdelivery. The message seems meant for people who look after encryption keys, and the company has never set one up.

The email went to the right person. When a customer-owned storage bucket on Claude Platform fails or recovers, Anthropic usually emails the organization's members whose role lets them manage encryption keys, such as `admin`. The role is what counts, and having a key isn't required. If the company later adds a customer-managed encryption key, members who can manage keys usually get an email when it fails or recovers as well.

Anthropic usually sends these emails, which leaves room for exceptions. For alerts that code can handle, organization webhooks (beta on the Claude API) deliver `external_storage.failed` and `external_storage.recovered` to organizations that have them turned on.